**Ground rules of the tres-report-create skill**

`tres-report-create` is a read/export skill in the TRES Finance plugin for Claude Code, and it tells Claude never to run mutations that modify platform data. Before triggering an export, Claude always confirms the report type and, where one is required, the date range. Unless the user says otherwise, `currency` defaults to `"usd"` and `outputFormat` to `"CSV"`. Transaction hashes, addresses, report IDs and `identifier_In` values are shown and passed in full, never truncated or shortened.